**Q: Our UI shows an activity feed of the tools a Claude Agent SDK agent uses. I filtered out `StructuredOutput` by name, but "Structured output provided successfully" still appears. How do I hide it fully?**

Skipping those calls is the right move. Claude Code adds `StructuredOutput` when `outputFormat` (TypeScript) or `output_format` (Python) is set, so it shouldn't be shown or logged as a step the agent chose.

Your name filter catches only the `tool_use` block. A `tool_result` block has no tool name, just the `tool_use_id` of the call it answers. Handle both halves this way:

1. When a `tool_use` block is named `StructuredOutput`, skip it and store its `id`.
2. When a `tool_result` block arrives, skip it if its `tool_use_id` equals a stored `id`.

Store every such `id`, because a schema mismatch makes the agent call the tool again within the same query.